A climbing-gym chain has one Claude Enterprise MCP tunnel install on Kubernetes with Helm, for class schedules, and another on Docker Compose, for gear inventory. Both now go out through a forward proxy, and the developer wants a single sign-off sheet for the pair.

The sheet needs different columns. The Helm install has three expected results: every pod shows `2/2` under `READY`, the `relay authenticated` lines in the tunnel client's log list the route names, and no `at capacity` line appears. The readiness figure comes from this command, with the install's own name in place of `mcp-tunnel` if it has another one:

```bash
kubectl -n mcp-tunnel get pods -l app.kubernetes.io/component=gateway
```

The Docker Compose install is judged on the two log results alone, so its `READY` column stays blank. On both, `relay authenticated` shows that Anthropic accepted the connect token, and a test with a tool call comes next.